A fitness-coaching platform tags each gym with small labels, and one label for an ended trial needs to go. The developer tried sending all the labels again without that one, yet it was still there afterward. The labels live in `metadata` on each gym's Claude Platform user profile, the record for that end customer.

An update through `POST /v1/user_profiles/{id}` merges `metadata` key by key. A key that is sent overwrites its stored value. A key that is left out stays unchanged, which explains why the label survived. Deleting a key means sending it with an empty string, as in this Python SDK call, where `profile_id` holds the `uprof_` ID:

```python
client = anthropic.Anthropic()

profile = client.user_profiles.update(
    profile_id,
    metadata={"trial_cohort": ""},
)
```

This removes `trial_cohort` and leaves the gym's other metadata keys as they were.